"Which subscription tier lost the most customers last month?" The head of customer success sends this to Priya, a BI developer, who would normally open the warehouse model, trace the relevant tables, write a query and then turn the rows into a sentence her colleague can use.

The `/write-query` skill in the Data plugin for Claude Cowork is built for that sequence. It reads the warehouse model, writes the SQL, and answers the business question. Priya adds the Data plugin, points Cowork at the folder that holds her dbt models and metrics library, and runs `/write-query` on the question as it was asked.

If an admin manages plugins in her organization and the Data plugin isn't available yet, she can still ask Cowork in a plain prompt to write the SQL, run it and explain the result.